**Code review: keys proposed for a shared Claude Code project file**

The pull request adds six keys to the project settings file, `.claude/settings.json`: `effortLevel`, `enableArtifact`, `disableWindowsBashCommandSplit`, `disableMobileSimulatorTools`, `disableRemotePreviewScripts` and `feedbackDrafts`. The Artifact line reads:

```json
{
  "enableArtifact": false
}
```

**`effortLevel`: approved.** It is allowed in any settings file. It supplies a default effort level only for models without a saved level of their own, so please don't describe it as setting the level for every model.

**`enableArtifact`: please confirm with the team.** The placement is valid. A `false` in any settings file turns the Artifact tool off, and no file can turn it back on. A teammate who wants the tool could not restore it from `~/.claude/settings.json` or `.claude/settings.local.json`.

**`disableWindowsBashCommandSplit`: remove.** On Windows it stops Claude Code from splitting a long Bash command into multiple arguments, but it can go only in managed settings, meaning the ones the organization deploys.

**`disableMobileSimulatorTools` and `disableRemotePreviewScripts`: remove both.** The first blocks Claude's tools in the desktop app's iOS Simulator pane. The second turns off scripts in HTML files that developers open in the desktop app's SSH and WSL sessions. Each is managed-only, so these requests belong with the administrator.

**`feedbackDrafts`: delete.** This setting was removed on December 7, 2026, together with Claude-drafted feedback. Its scope was user or managed, so the project file was the wrong location in any case.

Requested result: keep `effortLevel`, keep `enableArtifact` if the team agrees, and drop the other four.